Two 400 `invalid_request_error` messages from the Claude Messages API name web search when its call is waiting behind client tools. ``but no `web_search` tool was provided`` means that the follow-up request's `tools` no longer defines the tool. ``was found without a corresponding `web_search_tool_result` block`` means that text or other content came after the `tool_result` blocks. For other server tools, the names inside these messages differ.